To ask Claude about a piece of plain text and receive pointers to the passages supporting its answer, send the text and the question in the same user message. The text goes in the `data` field of a `text/plain` source within a Messages API `document` block, and `"citations": {"enabled": True}` on that block activates the Claude API's citations feature. This Python SDK call uses `claude-opus-5-6`:

```python
client = anthropic.Anthropic()

response = client.messages.create(
    model="claude-opus-5-6",
    max_tokens=1024,
    messages=[{
        "role": "user",
        "content": [
            {
                "type": "document",
                "source": {
                    "type": "text",
                    "media_type": "text/plain",
                    "data": "The grass is green. The sky is blue.",
                },
                "title": "My Document",
                "context": "This is a trustworthy document.",
                "citations": {"enabled": True},
            },
            {"type": "text", "text": "What color is the grass and sky?"},
        ],
    }],
)
```